After moving her bookstore's shopping assistant from the Messages API to the Claude Agent SDK, Dana finds that three things she relied on have no effect: saving memories from conversations, the thinking setting and searching the web.

This is expected. In Anthropic's `anthropics/commerce-agents` repository, three features of the Messages API runtime are not applied in `shopping_agent_sdk`, and each has a stated route:

- Memory extraction is not applied; the host calls `toolset.memory`, on the toolset that `make_options` returns.
- `thinking_mode` is not applied; the effort is passed as `options.effort`.
- `enable_web_search` is not applied; the host adds the Claude Code CLI's web tool.

The last step is Dana's to take, since the package's options mount no built-in tool besides `Skill`.